`FileParam::fromResource()`, a method of the `Anthropic\Core\FileParam` class in the Anthropic PHP SDK, wraps an open file handle so that it can be uploaded to the Claude Files API. It takes the handle from `fopen()` and a `contentType`, and the result goes into the `file:` argument of `$client->files->upload()`. No beta header is needed on SDK 0.43.0 or later.

```php
use Anthropic\Core\FileParam;

$file = $client->files->upload(
    file: FileParam::fromResource(fopen('upload_me.txt', 'r'), contentType: 'text/plain'),
);
```